**It passed at setup, so why plan for failure later?**

A public aquarium runs long sessions in which an agent plans tank maintenance and consults a second model. The developer assumed that once the configuration saved cleanly, the two models were accepted for good.

Claude Managed Agents (beta) validates the pairing of an agent's model and its advisor, the model it consults mid-turn, at three moments:

- Saving the agent: an invalid pair gets a 400 validation error.
- Creating a session: the same rejection applies.
- Starting each consultation: if the pair is no longer valid, that consultation fails and the session continues.

To be valid, the advisor has to meet a minimum capability level and be at least as capable as the agent's model, so equally capable models can pair. The advisor tool's model compatibility table lists the valid combinations. Advisor models aren't offered on Amazon Bedrock.